After adding discounted rates to `gateway.yaml`, a platform engineer restarted the company's Claude apps gateway and it refused to start, complaining about an unknown key. The server was running an older Claude Code build.

The `pricing` block, which sets what the gateway's spend meter charges instead of list price, has two prerequisites. First, the gateway server must run Claude Code v2.1.227 or later. Earlier versions don't recognize `pricing` and reject it at boot, which explains his failure.

Second, the file needs something for the rates to apply to. That means either an `admin:` block, which turns on spend limits, or, from v2.1.268 onward, a `managed:` block with at least one policy. His gateway had no `admin:` block, only managed policies, so upgrading to v2.1.268 or later satisfies both conditions.